# Decision guide: what to name in a `setMcpServers()` call (TypeScript Agent SDK)

`setMcpServers()` changes the MCP (Model Context Protocol) servers of a session. It resolves to this type:

```typescript
type McpSetServersResult = {
  added: string[];
  removed: string[];
  errors: Record<string, string>;
};
```

Resolution waits until newly added stdio, HTTP and SSE servers connect or fail, so the tools of those that connected are available on the next turn.

The table applies outside a cloud session. "In-process SDK server" means an MCP server that runs inside the application's own process.

| Goal | What to do | Result |
| :- | :- | :- |
| Add a stdio, HTTP or SSE server no earlier call added | Name it | In `added`, or in `errors` if refused |
| Keep one that an earlier call added | Name it with an identical config | Connection and tools stay; in neither list |
| Reconfigure that server | Name it with the changed config | Reconnected; in `added`, not `removed` |
| Drop a server an earlier call added, or an in-process SDK server | Leave it out | Disconnected; in `removed` |
| Run a new instance of an in-process SDK server | Omit it from one call, name it in the next | New instance |

Leaving a name out doesn't stop every kind of server. Stdio, HTTP and SSE servers from the `mcpServers` option, servers from settings files and plugin-provided servers keep running and are absent from `removed`.

Naming an in-process SDK server that is already registered, through `mcpServers` or an earlier call, keeps its running instance and its timeout. Its policies change only when the call passes a `tools` policy list for it. An empty list counts as a replacement, while passing no list leaves the policies in place.